Code Review, a pull request review plugin in the Claude marketplace on claude.com, gives each finding from its reviewer agents a score on a 0-100 confidence scale. Only high-confidence issues are posted as comments, and the default threshold is 80. According to the plugin's marketplace listing, this filtering has the effect of "dramatically reducing false positives and review noise".